**Endpoints Agent Proxy can't sign with SigV4**

Agent Proxy is the part of Claude Tag that signs requests for an **AWS SigV4** custom connector, reading the AWS service and region from the hostname. It can't sign a request to a hostname that places the region before the service name; an OpenSearch domain endpoint such as `my-domain.us-east-1.es.amazonaws.com` is an example. An API Gateway custom domain is also unsupported, and so is any non-AWS API that uses Signature Version 4.